**Q: We run our Claude Enterprise MCP tunnel with Docker Compose, not Kubernetes, and we just finished routing it through the company's HTTP forward proxy. What do I run to see whether it connected?**

Change into the install's deployment directory and filter the `tunnel-client` service's log:

```bash
docker compose logs tunnel-client | grep -E "relay authenticated|at capacity"
```

The pattern catches two messages at once. Lines with `relay authenticated` tell you that Anthropic accepted the tunnel client's connect token, and they should list your route names. A line with `at capacity` shouldn't show up at all. After the output looks right, follow up by testing the tunnel with a tool call.